# Design note: relating a group's unified Claude spend to its chat and session mix

**Context.** Our Claude Enterprise organization is on usage-based billing, and one group has moved to unified Claude, which merges chat and Claude Cowork. Most of the group's chat and Cowork usage now shows on the "Chat and Cowork unified" line. We want to see how that spend relates to the kind of work being done.

**Inputs.**

| Order | Data | What we take from it |
|---|---|---|
| 1 | Analytics API usage and cost (beta) | The group's total on the unified line, by member and day |
| 2 | Analytics API activity | The same members and days, divided into chat and sessions |
| 3 | OpenTelemetry | An estimated cost for each request in a cloud session |

**What "sessions" means.** The Analytics API reports a member's unified Claude activity in two parts. Chat is one. Sessions is the other, and it spans the cloud sessions where agentic work runs (Claude running code or working with files) as well as the Cowork desktop app. Tracking both parts per member lets us watch the split move over time.

**What OpenTelemetry adds.** It streams Cowork events to our existing observability tools. Each request in a Cowork session comes with its model, token counts, estimated cost, and duration, which also helps us judge how agentic the work is. Because the cost is an estimate, we will label it as one wherever it appears.

**Result.** Three things side by side: the group's total, how its activity divides, and an estimate for the sessions inside that total.

**Prerequisite.** Turning on the Analytics API and creating the key is something only our Primary Owner can do.